No single slot carries the project ID for Claude requests under Enterprise Frontier Safeguards (EFS) on Amazon Bedrock, where each end customer of a platform has a project of their own. The slot follows from the API being called, whether streamed or not. `Converse` looks in the request body for `projectIdentifier`. `InvokeModel` uses a header, `X-Amzn-Bedrock-ProjectIdentifier`. Messages also uses a header, but its name is `anthropic-workspace-id`. A developer working through an AWS SDK passes the value under the name `projectIdentifier`.